**`gen_ai.tool.description` and `gen_ai.tool.type`**

`gen_ai.tool.description` and `gen_ai.tool.type` are string attributes on OpenTelemetry tool spans, and both appear only on spans that the Anthropic SDK emits. Tool spans from the Claude API have neither of them. `gen_ai.tool.description` holds the description from the tool definition, and the SDK leaves the attribute off when that description is empty. `gen_ai.tool.type` has the value `function`.